# Stream Errors in the Go and Rust SDKs for the Claude API

By the time text begins to flow from a Claude API stream, the HTTP response has been committed as a 200. A failure after that point can't change the status line, so the API reports it inside the stream as an *error event*. The status attached to such an error is the original 200, or there is none. Logic keyed to one status, or to the class of one error code, therefore lets it pass.

Go programs receive every error event as `*anthropic.Error`, and Rust programs receive it as `StreamError::Event`. The other SDKs likewise funnel all error events into one type: `APIStatusError` in Python, `APIError` in TypeScript, `APIStatusException` in PHP, `SseException` in Java and `AnthropicSseException` in C#.

Since the type is the same for every event, the contents tell the cases apart. The first thing to examine is `error.type`, which takes one of the types documented for HTTP errors, for example `overloaded_error`.

Some events also include an *error code*, a more specific identifier. Take `enforced_spend_limit_reached`, the code for the monthly spend cap:

| SDK | Read the code with | Compare it with |
|---|---|---|
| Go | `ErrorCode()` | `anthropic.ErrorCodeEnforcedSpendLimitReached` |
| Rust | `error_code()` | `ErrorCode::EnforcedSpendLimitReached` |

Developers arriving from other languages know this check in a different shape. Python reads `error_code`, TypeScript `errorCode`, C# `ErrorCode`, Java `errorCode().orElse(null)` and PHP `getErrorCode()`, and each compares the result with `"enforced_spend_limit_reached"`. Ruby compares with the symbol `:enforced_spend_limit_reached`.